An agent that manages a 3D-print farm launches overnight jobs and handles other orders while they run. When a job finishes, the developer's code overwrites the old "printing" status in the history with the final outcome. In long sessions, the Claude API then returns an error that includes `The block is bound to a different conversation`.

One cause of that thinking block error is an async tool call that was running during compaction at a token threshold and that was later edited or removed. The print job is such a call if it was still running when compaction took place, so its entries must not be overwritten.

Leave the call and its latest result as they are in `messages`, which is `Messages` in C# and Go. Send later results, such as the finished-print report, in new blocks. Cleanup code that deletes completed calls must skip this call as well.